**Q: What's the exact v1 equivalent of `compaction_control={"enabled": True, "context_token_threshold": 100_000}` in the Anthropic Python SDK's tool runner, and can I set the threshold lower?**

In version 1 of the Anthropic Python SDK, that argument is replaced by server-side compaction, in which the API itself summarises the conversation. You enable the `compact-2026-01-12` beta and describe the trigger in `context_management`:

```python
runner = client.beta.messages.tool_runner(
    ...,
    betas=["compact-2026-01-12"],
    context_management={
        "edits": [
            {"type": "compact_20260112", "trigger": {"type": "input_tokens", "value": 100_000}}
        ]
    },
)
```

You can lower `value`, but the trigger threshold must be at least 50,000 tokens. If your old `context_token_threshold` was below that, raise the number when you migrate. Server-side compaction has further options, including `pause_after_compaction` and custom `instructions`.